A duration logged by Anthropic's Rust SDK is a number, held in a field that ends in `_ms`, and each log event names one of the targets found in `src/lib.md`. When hand-written code in the `anthropic` crate has to wait, it uses the client's `AsyncSleep`. When it needs time, it takes it from a module that works on wasm too, which the repository's `CLAUDE.md` names as `crate::time`.